**After all the enterprise sign-in steps are done, how does my MCP client actually fetch data? I've lost track of which token goes where.**

It uses the MCP access token. In SEP-990, the Model Context Protocol (MCP) proposal created on 2025-06-04, the final stage is a loop: the client calls the MCP API on the MCP resource server with the access token, receives an MCP response with data, and repeats.

The other two tokens belong to earlier steps. The ID Token is exchanged at the enterprise identity provider (IdP) for an ID-JAG, and the ID-JAG is sent to the MCP authorization server to obtain the access token. SEP-990 is a Final proposal kept as a historical record, and the current MCP specification and changelog hold the authoritative requirements.